The `slab/` and `media/` prefixes must be empty before you delete the storage destination of a customer-owned Amazon S3 bucket for Enterprise Frontier Safeguards (EFS, in beta) on Claude Platform. That delete ends Anthropic's use of the bucket. Check both prefixes at the top of the bucket and under `safeguards-data/`. Most of their contents leave without your help a few days after the retention period ends for the last data sent there. Deleting anything sooner loses data, and Anthropic doesn't warn you.